**Q: My Claude-based agent calls several tools per task. The eval logs one duration and one cost per run, and I can't tell why some runs drag. What should I be logging?**

Break the numbers down by call. For an agentic eval, record tokens, cost and timing for every model call and every tool call, in addition to totals for the episode (one complete run of the task).

With episode totals alone, a slow tool is indistinguishable from a slow model. Suppose your agent queries a search backend that is sluggish that day: the run's duration goes up, and a single figure gives you no way to know whether Claude or the backend used the time. Per-call rows show where the seconds and tokens went, so you can attribute the delay correctly.